A museum educator has just approved the last part of her proposal for a school visit program. Every heading now has finished text, and she wants to know whether the draft goes straight to testing or gets one more look as a whole.

It gets one more look under the doc-coauthoring skill, which Anthropic publishes in the anthropics/skills GitHub repository. When all sections are drafted and refined, the skill has Claude announce this and say that it will review the complete document one more time. The review covers overall coherence, flow and completeness, and Claude provides any final suggestions. Claude then asks whether the user is ready to move to Reader Testing, the stage in which a fresh Claude with no context tries the document, or wants to refine anything else. The educator makes that choice herself.